**To know which websites Claude can't visit in the browser, is reading the blocked sites list enough?**

No, you also need the default policy. The Compliance API's `GET /v1/compliance/organizations/{organization_id}/settings` returns three related settings. `claude_in_chrome_default_site_policy` (admin setting "Default for all sites") says whether sites are allowed or blocked by default when Claude uses a browser:

- With `allow`, Claude can use every site except those in `claude_in_chrome_blocked_sites` ("Blocked sites").
- With `block`, Claude is limited to the sites in `claude_in_chrome_allowed_sites` ("Allowed sites").

So read the policy first, then the matching list. Under `block`, a site missing from the blocked list is still off limits unless it appears in the allowed list, because the default policy can block sites that the blocked list never names.